Dmitri wrote a routing rule on his company's relay server that compares each incoming URL with the exact string `/v1/messages`. His hand-made test requests pass, yet requests from Claude Code never match the rule.

The cause is the query string. Claude Code posts inference requests to:

```
/v1/messages?beta=true
```

An LLM gateway for Claude Code should match on the path, not the full URL, so Dmitri changes the rule to compare only the path part, `/v1/messages`.

If he later exposes the rawPredict format for Google Cloud's Agent Platform (formerly Vertex AI), he has a second detail to handle. The method suffixes are attached to the publisher model path, so a streaming request looks like this:

```
/projects/{project}/locations/{location}/publishers/anthropic/models/{model}:streamRawPredict
```

His rule there must recognize the suffix at the end of that longer path.